After an upgrade, a supplier-vetting agent for a furniture importer began logging 400 errors. They appear only when the agent tries to pick up a web research turn that stopped early. The upgrade switched on a beta that allows one turn to span several requests.

That beta is Resumable Messages in the Claude Messages API, and it changes how a `pause_turn` response is continued. `pause_turn` is the stop reason returned when the loop running server tools such as web search reaches its iteration limit. The agent's old code simply sent the response's `content` back as an `assistant` message, which is the procedure for requests that don't enable Resumable Messages.

When a request does enable Resumable Messages, the paused response is continued with its resumption token. A continuation request that enables the beta and carries no token can return a 400 error, so the agent needs to include the token from the paused response.